**Is it one session per file in Claude Managed Agents? My task needs a dataset, a config and a script together.**

A single session can hold all three. In Claude Managed Agents (beta), the `resources` array that you pass at session creation takes one entry per file, each pointing to a file ID from a Files API upload. In Python:

```python
resources = [
    {"type": "file", "file_id": "file_abc123", "mount_path": "/data.csv"},
    {"type": "file", "file_id": "file_def456", "mount_path": "/config.json"},
    {"type": "file", "file_id": "file_ghi789", "mount_path": "/src/main.py"},
]
```

Adding a fourth file means adding a fourth entry, and you can continue up to the limit of 500 files per session. The nested path `/src/main.py` needs no preparation, since parent directories are created automatically.